`/modern-web-guidance` is the command provided by the Modern Web Guidance plugin, which is listed in the Claude marketplace. Using it explicitly triggers a search for guidance on a specific web feature or use case. It is one of the direct ways to invoke the plugin's skill, which otherwise activates automatically during web work.

```
/modern-web-guidance
```